`CLAUDE_CODE_DISABLE_NESTED_SESSION_ID` is a Claude Code environment variable meant for a self-hosted runner's environment. With the value `1`, a `claude -p` run that starts inside a session uses that session's ID and transcript instead of getting its own. The variable requires Claude Code v2.1.317 or later.

```bash
export CLAUDE_CODE_DISABLE_NESTED_SESSION_ID=1
```